**Q: New to this. To hook TestChimp MCP up to Claude, I need to generate an API key in TestChimp and paste it somewhere, right?**

No, there are no API keys to copy. TestChimp MCP, listed in the Claude marketplace, signs you in with OAuth. During sign-in you reach a consent page, and on that page you pick the TestChimp project to connect. That project is the one TestChimp MCP reads coverage signals from, such as scenario coverage, API contract coverage and TrueCoverage from real user behaviour. The listing ties the lack of API keys directly to this flow: OAuth handles sign-in, and project selection happens on the consent page.